A null email address is expected, not a defect, in Access Transparency events on the Compliance API Activity Feed. Anthropic does not disclose which employee viewed covered content, so every `anthropic_access` activity carries the same value, `{ "type": "anthropic_actor", "email_address": null }`, in its `actor` field. What the event does reveal is the team and the reason. A team such as `Safeguards` appears in the string `accessor_department`, and a reason such as `safety_review` appears in the enum `reason_code`.